Forgetting to store a token for an MCP server does not make Claude Managed Agents (beta) skip that server. The connection goes ahead with no credentials, and a server that demands authentication causes it to error. Whether a token gets injected depends on one comparison: some MCP credential in the vaults attached to the session must match the server the agent is connecting to by its `mcp_server_url`.